**Q: I'm new to the Claude API's analytics. How do I see activity for the whole company, and how do I see it person by person?**

A: Two of the beta organization analytics endpoints cover those views.

```
GET /v1/organizations/analytics/summaries
GET /v1/organizations/analytics/users
```

The first, Get Activity Summaries, returns organization-wide activity summaries for a date range. The second, List User Activity, returns per-user activity for a given day. They differ in time span as well as in scope: summaries cover a range of dates, while the user listing covers one day. List User Activity also uses cursor-based pagination, meaning the results come in pages and a cursor marks your place in them.